**Why send messages to an agent that has no tools?**

Doing so is how you obtain test pods. Checking whether pings are blocked in self-hosted Claude Managed Agents on Kubernetes takes a pair of running sandbox pods, and neither may have had a session run a command in it. When no such pair exists, open two sessions of a tool-less agent and message both. Afterwards you need one pod's name to ping from and the other's address to ping, and the sandbox label selector returns both:

```bash
kubectl -n cma get pods -l anthropic.com/role=sandbox -o wide
```